Kofi organizes a local meetup whose members share Claude Code plugins. He plans a shared catalog and has shortlisted `claude-community` and `claude-plugin-directory` as names.

Neither works for his plugin marketplace, which is the catalog defined by a `marketplace.json` file. Claude Code reserves three community marketplace names: `claude-community`, `claude-plugins-community`, and `healthcare`. It also reserves two plugin directory names: `anthropic-plugin-directory` and `claude-plugin-directory`.

Both groups follow the same rule as the official marketplace names. They are reserved unless the marketplace comes from a `github` or `git` marketplace source under `github.com/anthropics/`, where a marketplace source is the object telling Claude Code where to fetch the marketplace file. The meetup's repository sits under Kofi's own account, so the exception doesn't apply. He sets `name` to `accra-dev-meetup` instead.